**Choosing the fix for a Microsoft 365 connector error in Claude**

Admins of Claude's Microsoft 365 connector can pick a remedy from the symptom. Admin consent, which comes up often below, is the authorization that a Microsoft Entra Global Administrator grants for the tenant, either through Claude's connection flow or manually in Microsoft Entra ID.

**The member can't authenticate.** Four checks apply. The account must belong to a Microsoft Entra tenant and not be a personal Microsoft account. Its Microsoft 365 license must be active. Admin consent must have been granted by one of the two routes. Finally, see whether a Conditional Access policy in the tenant is blocking the connection.

**Members see "Failed to call tool."** A permission may have been selectively revoked in Entra. To suppress the error, members turn off the corresponding tool in their Microsoft 365 settings. To restore the permission, repeat the manual consent steps in Entra ID.

**A Teams tool returns 403 "Missing scope."** The tenant consented before Team.ReadBasic.All, which Claude needs to list a user's teams, joined the permission set. A Global Administrator repeats manual consent in Entra ID. Reconnecting through Claude won't add the permission, since the consent screen no longer appears once the tenant has approved the connector. Repeating consent grants the full current set, write permissions included, so revoke again any write permissions that were removed on purpose.

**Write tools are missing.** Confirm that an Entra administrator consented to the updated permission set with write scopes. Confirm that write tools are enabled in the connector configuration, or that a role-based access policy grants them to the member. The member then disconnects and reconnects Microsoft 365 in Customize > Connectors.